**Lab: recomputing the ratios in a hill-climb status table**

In the `/claude-api hillclimb` loop, each round changes a Claude-powered app and reruns a fixed eval. The status table gives every round one row: round number, a one-line change, quality (test, train), performance (s/turn, out toks, tool calls) and cost (`$/run`, spend). Round 0 is the baseline. Here is an illustrative table:

| round | change (one line) | test | train | s/turn | out toks | tool calls | $/run | spend |
|---|---|---|---|---|---|---|---|---|
| 0 | baseline | 0.62 | 0.60 | 19.8 | 480 | 3.1 | $2.60 | 2.60 |
| 1 | when-to-search rule | 0.70 | 0.73 | 19.5 | 492 (1.0×) | 4.2 (1.4×) (up) | $2.97 (1.1×) | 9.70 |
| 2 | effort=medium | 0.68 | 0.71 | 11.2 | 310 (0.6×) (down) | 3.0 (1.0×) | $1.40 (0.5×) (down) | 12.90 |

**Step 1: find the denominator.** Round 2 makes 3.0 tool calls. Dividing by the baseline's 3.1 gives about 1.0×, which matches the cell. Dividing by round 1's 4.2 would give 0.7×, which does not. The ratios refer to round 0.

**Step 2: check the others.** 492 / 480 rounds to 1.0×, 310 / 480 to 0.6×, $2.97 / $2.60 to 1.1× and $1.40 / $2.60 to 0.5×. Only out toks, tool calls and `$/run` carry ratios.

**Step 3: separate the cost columns.** `$/run` describes that round's variant and drops in round 2. The spend column is accumulated and climbs from 9.70 to 12.90.

**Step 4: pick the best round.** Round 2 is the newest and the cheapest, yet round 1 leads, because "best" follows the test score and 0.70 beats 0.68.